**The Anthropic account team: list files and refused marks**

The Anthropic account team supplies the Enterprise Frontier Safeguards (EFS) eligibility list to a platform that can't use the API. Ask them for the list and for each new version, and they send each one as a CSV file with that version's ID. The same team is the contact when a request that marks a customer returns a 403 error. One exception applies on Claude Platform: if customers apply to Anthropic directly, that 403 is expected and needs no fix.